Sessions that work normally for about 30 minutes and then fail with `401 authentication_error` on each API call using the OAuth token are a known symptom in Claude Code self-hosted environments (public beta for Team and Enterprise plans). The first token has expired, and its replacement never arrived, because the runner sends rotations over the stdin of the Claude Code child process. A wrapper script cuts that stdin off when it backgrounds the child with a bare `&`:

```bash
"$CLAUDE_RUNNER_CLAUDE_BIN" "$@" &
```